"It's broken, please fix it," types a developer at a wholesale coffee ordering portal. His packaged reporting instructions let fake customers slip into a regional total, and that one line is all he has told the Claude chat that helps him edit them.

The instructions are an Agent Skill on Claude Platform, and feedback on a Skill should be specific. The editing instance is "Claude A," and the instance that ran the report with the Skill loaded is "Claude B." Claude A should receive the current `SKILL.md`, the Skill's main file, along with a description of what happened. A useful message reads: "I noticed Claude B forgot to filter test accounts when I asked for a regional report. The Skill mentions filtering, but maybe it's not prominent enough?"

He then reviews Claude A's recommendations, applies them and reruns similar requests with Claude B.